Anthropic's dcf-model skill, published in the financial-services repository on GitHub, gives a separate profile for mature or stable companies in a discounted cash flow (DCF) valuation. The projection period is shorter, at 3-5 years. Growth is modest, at GDP +1-3%, and margins are held stable. The recommended weighted average cost of capital (WACC) is lower, in the 7-9% range. The analysis focuses on cash generation and capital allocation.